**Q: I'm new to Zoom's API and a bit lost. In the meeting dashboard example from the Zoom plugin for Claude, I'm guessing the client ID and secret get sent in the request body to get a token?**

They don't go in the body, which is null. The example (partner-built/zoom-plugin in anthropics/knowledge-work-plugins) joins `ZOOM_CLIENT_ID:ZOOM_CLIENT_SECRET`, encodes that string in base64, and sends it in an `Authorization: Basic` header. The grant type and account ID travel in the URL's query string.

```javascript
async function getAccessToken() {
  const credentials = Buffer.from(
    `${process.env.ZOOM_CLIENT_ID}:${process.env.ZOOM_CLIENT_SECRET}`
  ).toString('base64');

  const response = await axios.post(
    `https://zoom.us/oauth/token?grant_type=account_credentials&account_id=${process.env.ZOOM_ACCOUNT_ID}`,
    null,
    { headers: { 'Authorization': `Basic ${credentials}` } }
  );

  return response.data.access_token;
}
```

The token is read from the `access_token` field of the response.